# Pull request: slim down the warehouse agent's strict tool schemas

**Summary.** Requests from our inventory agent on the Claude API (`claude-opus-5-6`) were reaching the 180-second compilation timeout. The agent uses strict tool use, meaning tools with `strict: true`, which follows the structured outputs schema rules. Some rules and limits differ on Claude 5.5 and earlier models.

**Why it happened.** We send 90 strict tools, well below 256 per request, the sole explicit complexity limit. The API limits complexity because more complex schemas take longer to compile, and the timeout is its last line of defense. Passing the explicit check did not protect us: tool count, nested objects, union types, and optional parameters interact, and together they can inflate the compiled result disproportionately.

**Changes.**

- Each request now carries only the tools for its workflow.
- Deeply nested location objects are flattened.
- Parameters that no caller used are deleted.

Reducing complexity is the fix for the timeout, and equally for the 400 error `Schema is too complex for compilation.` if we ever see it.

**Absent values.** The remaining fields that might have no value are now required and accept `null`, a good practice on any model to avoid losing values:

```json
{
  "type": "object",
  "properties": {
    "sku": { "type": "string" },
    "bin": { "type": ["string", "null"] }
  },
  "required": ["sku", "bin"],
  "additionalProperties": false
}
```

**Please check in review.**

1. On Claude 5.5 and earlier models, a property such as `bin` counts toward the limit on union types, so check the total before any switch to those models.
2. One handler took the first input value as the SKU. It now reads `sku` by name, because strict tool inputs can arrive with properties in any order. With most schemas, optional properties in JSON outputs can move around too.